Which key should go into the script? Oksana, an IT administrator at an architecture practice on Claude Enterprise, is setting up a job that pulls plugin files for a teammate who reviews changes, and she isn't sure what permissions to request.

The job calls the Download Plugin Version Archive endpoint of Anthropic's Plugins API, `GET /v1/organizations/plugins/{plugin_id}/versions/{version}/content`. It accepts two kinds of credential. One is an Admin API key carrying the `read:plugins` scope or the `read:org_audit` scope. The other is a Compliance Access Key carrying `read:compliance_org_data`, but that scope is accepted only while the Compliance API is enabled.

If Oksana's organization doesn't have the Compliance API enabled, an Admin API key with one of the two scopes is the option that works. The Plugins API is unavailable to Claude Console organizations and to organizations with HIPAA readiness enabled.